**Q: I'm new to administering Claude Enterprise. Which of the everyday chat abilities, like talking to Claude or having it make files, does the BAA include?**

Chat, Voice, Web search and Research in Claude Enterprise are all eligible under Anthropic's Business Associate Agreement (BAA). File creation and code execution is eligible too, with one exception: network access and external sites are excluded.

None of this is automatic. A standard Claude Enterprise plan includes no BAA coverage until the organization's Primary Owner activates HIPAA compliance in organization settings under "Data and privacy" and accepts the BAA. The agreement then covers only the single organization that accepted it.